The Models API answers questions about Claude models themselves. When it became available in the Claude API without a beta header on December 17, 2024, Anthropic listed three uses for it: querying the available models, validating model IDs, and resolving model aliases, which are alternate names for models, to their canonical model IDs.